A materials chemist leading a small lab wants to screen more ingredients for a new product without stretching the schedule. TAMKO Building Products reported doing both in its roofing research. CEO David Humphreys told Anthropic that Claude acts as a thought partner in TAMKO's R&D, one of four business levers the company chose for AI. His example was HailGuard, TAMKO's newest shingle at the time of the interview. According to Humphreys, the HailGuard team considered two and a half times as many raw materials as it had for the product HailGuard replaces, tested 50 percent more formulations, and cut the development cycle in half.